Priya maintains her team's internal bug tracker. Several times a day she watches engineers copy an issue's description, open a new browser tab, paste the text into Claude Code, and then pick the right repository by hand. She wants one button on each issue that does all of that.

Claude Code cloud sessions support this through the claude.ai/code URL. A cloud session runs Claude Code on cloud infrastructure, and adding query parameters to the URL pre-fills the prompt, the repositories and the environment for a new one. Priya's button can build a link that carries the URL-encoded issue description as the prompt, so the engineer lands on a form that is already filled in. Cloud sessions are available on Pro, Max, Ultra and Team plans, and for Enterprise users with a seat that includes Claude Code.